A technical writer uses Claude Code across many sessions, often with text copied from web pages and forum posts. He worries that hidden characters, or text dressed up to look like the tool's own markup, could end up in saved notes and be fed back to Claude later. He has been opening the notes in an editor to hunt for oddities.

Claude Code handles this when it loads auto-memory, which consists of `MEMORY.md` and recalled memory notes. Version 2.1.284 (September 28, 2026) improved that loading so that invisible characters and tags imitating Claude Code's own markup are neutralized in both before they reach Claude.

He runs `claude --version` to confirm that he is on 2.1.284 or later, which gives him this improvement.